**Q: I make display ads all day and I'm curious about the mechanics. How does someone actually use the Figma plugin that Austin Lau built with Claude Code?**

There are three steps. Lau, a growth marketer at Anthropic, first specifies the frame of the creative he wants to vary. Next he pastes in all of his headline copy variations from a Google Sheet, and he does that only once. A single click then generates dozens of ad variants. In Anthropic's January 2026 article about his workflows, he explains that "with the click of a button, the Figma plugin will create all the different permutations for that single image."